**Should the date in my `anthropic-beta` value be the day I send the request?**

*I saw `agent-memory-2026-07-22` in a Claude API example and figured the suffix was a timestamp I fill in, so I was about to generate it from the system clock.*

Leave the date alone. In a Claude API beta name shaped like `feature-name-YYYY-MM-DD`, the trailing date records when that beta was released. So `agent-memory-2026-07-22` points to a July 22, 2026 release, and `context-management-2025-06-27` to June 27, 2025. The date is a fixed part of the name, whatever day your request goes out.

A value built from today's date wouldn't match the documented name, and the Claude API answers an invalid beta name with a `400` error. Hard-code the documented string in your header or in the SDK's `betas` list.